**I've always shrunk old images in the history before each call to save tokens. Harmless, right? It's the same picture.**

It isn't harmless on Claude models with preserved thinking. If your code clears, shortens, or re-encodes something it already sent, the thinking after that point becomes invalid. The request then fails the prefix check, which compares what came before a thinking block, and can get a 400 error from the Claude API.

Move the step earlier. Downscale an image, or shorten a long tool result such as a test log, before you first send it, and then send that same version on every later request. To clear old tool results later on, use the context editing beta instead of rewriting the history.